**Q: I imported `AnthropicClient` for my Claude project, but the compiler still can't resolve `AnthropicOkHttpClient`. Aren't they in the same package?**

They live in different packages of the Anthropic Java SDK, which is why client creation takes two imports:

```java
import com.anthropic.client.AnthropicClient;
import com.anthropic.client.okhttp.AnthropicOkHttpClient;

AnthropicClient client = AnthropicOkHttpClient.fromEnv();
```

`AnthropicClient`, in `com.anthropic.client`, is the type you declare your variable with. `AnthropicOkHttpClient` is one level deeper, in `com.anthropic.client.okhttp`, and it is the class that produces the client, either through `fromEnv()` or through a `builder()` chain ending in `.build()`. Add the second import line and the name resolves.